`CLAUDE_CONFIG_DIR` is an environment variable that decides where Claude Code's wizard for Google Cloud's Agent Platform (formerly Vertex AI) saves its settings. When the variable is set, the wizard writes to `$CLAUDE_CONFIG_DIR/settings.json`. When it is not set, the wizard writes to `~/.claude/settings.json`. In both cases the wizard's result goes into the `env` block of that user settings file.